**Q: Is an MCP tunnel usable only through agents configured in the Console? My app calls the Messages API directly.**

Your app can use it too. Each MCP server exposed through an MCP tunnel on Claude Platform has a hostname under your tunnel domain, such as `docs.<your-tunnel-domain>`, and you can hand that hostname to Claude in two ways. One is to attach it to an agent in the Claude Console. The other, which fits your case, is to pass it to the Messages API through the MCP connector. The feature is a research preview on the Claude API, and its beta header is:

```
mcp-client-2026-11-21
```